Three terminal windows are open on a developer's screen at a bowling-league scoring startup, one for each container she plans to launch separately. She also expects to write separate launch notes for a teammate on Windows.

The MCP tunnels quickstart for Claude Platform (research preview), which links Claude to a private MCP server, starts everything at once. Its `docker-compose.yaml` defines the proxy (`mcp-proxy`), `cloudflared` and the sample server (`hello-mcp`). From the `mcp-tunnel` directory, one command brings up all three, and it is identical on macOS, Linux and Windows PowerShell:

```bash
docker compose up -d
```

Startup takes a few seconds. If checking the `mcp-proxy` logs for `route configured`, or the `cloudflared` logs for `Registered tunnel connection`, returns nothing right away, she should run the checks again.